**Removing Desktop's tools also affects two CLI servers**

Suppose Claude can no longer use the built-in `computer-use` or `claude-in-chrome` servers in the Claude Code terminal CLI after an administrator blocked Claude Desktop's own tools. That side effect follows whenever the CLI reads managed settings holding the nine deny rules below, which match Desktop's MCP servers for Code tab sessions by Desktop's names for them. Two of the entries, `mcp__computer-use` and `mcp__claude-in-chrome`, carry the same names as those CLI servers.

```json
{"permissions": {"deny": ["mcp__ccd_*", "mcp__terminal", "mcp__scheduled-tasks", "mcp__Claude_Browser", "mcp__computer-use", "mcp__claude-in-chrome", "mcp__Claude_Code_iOS_Simulator", "mcp__mcp-registry", "mcp__visualize"]}}
```